**Q: With the Zoom Meeting SDK for Linux, which services and callbacks get set up before the join call?**

The example in the Linux guide of the Zoom plugin for Claude includes `meeting_service_interface.h` and creates two services, using `CreateMeetingService` for an `IMeetingService` and `CreateSettingService` for an `ISettingService`. It then registers a `MeetingServiceEventListener` on the meeting service with three callbacks: `onMeetingJoined`, `onMeetingEnds` and `onInMeeting`. Only after that does it fill a `JoinParam` and call `Join(joinParam)` on the `IMeetingService`.

```cpp
#include "meeting_service_interface.h"

IMeetingService* m_pMeetingService;
ISettingService* m_pSettingService;

void JoinMeeting() {
    CreateMeetingService(&m_pMeetingService);
    CreateSettingService(&m_pSettingService);

    m_pMeetingService->SetEvent(
        new MeetingServiceEventListener(&onMeetingJoined, &onMeetingEnds, &onInMeeting)
    );

    JoinParam joinParam;
    // fill joinParam here
    m_pMeetingService->Join(joinParam);
}
```